An Anthropic Console API key or a third-party provider is enough to run the Claude Code CLI, but it cannot reach a group of features tied to a claude.ai sign-in. That group contains the commands `/access` and `/eval-builder`, `/schedule` for cloud scheduled tasks, and Artifacts on Pro, Max, Ultra, Team, and Enterprise. It also holds voice dictation, computer use, the Chrome extension, MCP events, Remote Control, Ultrareview, cloud sessions, and Claude Code on mobile.